**How to turn on Claude artifacts for a Team or Enterprise organization**

Artifacts are items such as decks, docs and dashboards that users build with Claude and can publish to a shareable Anthropic-hosted page. On Team and Enterprise plans, an organization setting controls them.

Check your role before you begin. Changing organization settings takes an Owner or Primary Owner. On Enterprise plans, a person in a custom role that carries the appropriate admin permissions can also do it.

1. Open Organization settings > Capabilities and turn on "Cloud code execution and file creation." This step comes first.
2. Go to Organization settings > Artifacts.
3. Turn on Artifacts. Users can now create artifacts, publish them to an Anthropic-hosted page, and share them within your organization.
4. Stay in Organization settings > Artifacts and look under Templates. A template is the starting point a user picks when creating an artifact. Turn on the ones you want to offer. If you switch a template off later, the artifacts that users already made from it aren't affected.
5. Decide on sharing outside the organization, which has two controls of its own. External sharing lets users share an artifact with anyone who has the link. Email invitations outside your organization lets users invite specific outside people by email.

The two settings in the last step are independent, so turning on one leaves the other as it was. An organization that wants both public links and email invitations has to turn on each setting.